Six dollars per million tokens separate the two prompt cache write rates on one Claude model: $16 USD for the 1-hour duration against $10 for the 5-minute duration. Reading cached tokens back lists at $0.20 per million, input at $8 and output at $40. On the Messages API its default effort level is `high`. The model is Claude Fable 5.2, and its cache read price does not carry over to every other Claude model.